In Step 1 of the Claude for Manufacturing `onboarding` skill, a system without a supported connector gets a short reply, such as "No supported connector for SolidWorks. I'll run it on exports for now and look at connector options at the end." Claude records the name for Step 12 and does nothing more: no search, no setup steps and no mention of `custom-connector`. Connector options are not moved earlier even if the user wants "just the systems part." They come after the gaps list, or when the user asks for them by name.